Holding replies until a `requires_action` idle shows up is a mistake while a Claude Managed Agents (beta) session is processing, say, hundreds of documents across a run's threads. Calls from those threads that need an approval or a custom tool result are cross-posted to the primary thread, and each should be answered as soon as its event comes in. This rule applies to the threads of a dynamic workflow run.